Lena is a student with a class project that exists only on her laptop. She ran `git init`, made some commits, and never added a remote. She'd like Claude Code to try a redesign in a separate copy, but she wonders whether she must publish the project somewhere first.

She doesn't have to. Claude Code's `--worktree` flag creates a git worktree, a second working directory on its own branch:

```bash
claude --worktree redesign
```

The default base, `"fresh"`, normally branches from the repository's default branch on the remote. Claude Code has a fallback for when that isn't available: if no remote is configured, or if `origin/HEAD` isn't cached locally and can't be fetched, the worktree branches from the current local `HEAD`. Lena's repository has no remote, so her redesign starts from whatever commit she has checked out, without any change to `worktree.baseRef`.